After a deployment, a tax-season bookkeeping assistant starts logging this 400 error from Amazon Bedrock:

```
messages.4.output_config: Extra inputs are not permitted
```

The developer had added a `role: "system"` message that sets `output_config.effort`, hoping to change Claude's effort partway through a conversation over the InvokeModel API on `bedrock-runtime`.

The number in the error is a pointer. It is the index of the `system` message in the `messages` array, here index 4, and the general form is `messages.N.output_config: Extra inputs are not permitted`. Per-message effort is in beta, and this error can appear when either of its two requirements is unmet. The developer should first confirm that the request sends the `mid-conversation-output-config-2026-07-01` beta. If it does, the next check is whether the model is listed for Amazon Bedrock (`bedrock-runtime`) under per-message effort availability.